**Q: Our self-hosted Claude Code runner image is fairly old. A session reports a deleted branch, but I can see the branch on the host. Can the error be wrong?**

Yes, on runners older than v2.1.301. Before that version, other failures that had `couldn't find remote ref` in their error output were also reported as a deleted branch, so the message may describe the wrong problem. If the branch exists and the runner predates v2.1.301, upgrade the runner so that a different failure shows its own error. You can check the installed version with:

```bash
claude --version
```

After upgrading, send the session a new message, or start a new session from a pushed branch. Claude Code self-hosted environments are in public beta on Team and Enterprise plans.